A freelancer building an internal staff directory has token fetching working and now wants to request users from Zoom. He is unsure which address and headers the call takes and where the secrets come from.

In the Zoom plugin's Authentication Guide (Anthropic's `knowledge-work-plugins` repository), the Node.js `ZoomAuth` class for Server-to-Server OAuth has an `apiRequest` method that builds each call like this:

```javascript
url: `https://api.zoom.us/v2${endpoint}`,
headers: {
  'Authorization': `Bearer ${token}`,
  'Content-Type': 'application/json'
}
```

The credentials come from three environment variables, and a call names the method and endpoint:

```javascript
const zoom = new ZoomAuth(
  process.env.ZOOM_ACCOUNT_ID,
  process.env.ZOOM_CLIENT_ID,
  process.env.ZOOM_CLIENT_SECRET
);

const users = await zoom.apiRequest('GET', '/users');
```

That request goes to `https://api.zoom.us/v2/users` with the access token sent as a bearer token.